**The Auto-update channel option in Claude Code**

**Auto-update channel**, found under `/config` in Claude Code, sets the release channel that updates follow. The same choice can be written into settings.json as the `autoUpdatesChannel` key:

```json
{
  "autoUpdatesChannel": "stable"
}
```

Selecting stable has one risk on a native installation: Claude Code can move down to a version older than the one currently installed. Pinning `minimumVersion`, a floor below which updates refuse to install, prevents that downgrade.